Preparing a Rust project to call the Claude API takes a recent enough toolchain and two dependencies. The minimum toolchain version is Rust 1.94.1. One dependency is the Tokio runtime, installed with `cargo add tokio --features macros,rt-multi-thread`. The other, installed with `cargo add anthropic`, is the Anthropic Rust SDK itself, an async library that is in beta.